Does the job description name pages to find or a URL to read? That question decides web access for a Claude Managed Agents agent. A task that must locate pages calls for `web_search`, and one that must read a given URL calls for `web_fetch`. A vague "help with anything" brief justifies neither, so both stay disabled until a real need appears. When one does, the matching entry in the prebuilt toolset's `configs` is set to `enabled: true`:

```yaml
configs: [{name: web_search, enabled: true}, {name: web_fetch, enabled: false}]
```